**Zoom Cobrowse SDK codes 1001, 1011, 1016: what do they mean?**

According to the zoom-cobrowse-sdk skill, a reference skill in the partner-built Zoom plugin of the anthropics/knowledge-work-plugins repository, 1001 is `SESSION_START_FAILED`, 1011 is `SESSION_JOIN_FAILED` and 1016 is `NETWORK_ERROR`. All three appear in the skill's list of session errors, including 1016, even though its name does not begin with `SESSION`. The skill's troubleshooting index also groups 1001, 1011 and 1016 together as session start/join failures. For each of these codes, the skill links to its own entry in `troubleshooting/error-codes.md`, the file for error code lookup and solutions.